**Q: One developer's laptop doesn't seem to pick up our Claude Code server-managed settings. How can I see what happened when it tried to download them?**

Have that developer run `claude doctor` and read the `Managed settings (remote)` line. This check requires Claude Code v2.1.248 or later. The line shows how the fetch from Anthropic's servers went on that machine, as one of four outcomes:

- The delivered settings loaded.
- Your organization has no server-managed settings configured.
- The fetch failed. The line gives the cause and says whether a cached policy still applies.
- Claude Code skipped the fetch. The line gives the reason.

If the fetch hasn't finished yet, the line reports that it is still in progress.